**What does a complete TypedDict tool look like?**

*Could someone show a whole Python Agent SDK tool with a typed schema, one optional argument, and the return value?*

Define a TypedDict class and pass it as the third argument, `input_schema`, of the `@tool` decorator:

```python
from typing import Annotated, Any, NotRequired, TypedDict
from claude_agent_sdk import tool


class ForecastArgs(TypedDict):
    latitude: Annotated[float, "Latitude coordinate"]
    hours: NotRequired[Annotated[int, "How many hours of forecast to return"]]


@tool("get_forecast", "Get the hourly forecast for a location", ForecastArgs)
async def get_forecast(args: dict[str, Any]) -> dict[str, Any]:
    hours = args.get("hours", 12)
    return {"content": [{"type": "text", "text": f"{hours}-hour forecast for {args['latitude']}"}]}
```

Because `hours` is `NotRequired`, the function reads it with `args.get("hours", 12)`, falling back to 12. The returned dict holds a `content` list with one text item. These imports suit Python 3.11 and later; on Python 3.10, take `TypedDict` and `NotRequired` from `typing_extensions`.